Wanting a replay gallery of everything Claude did while arranging slides in a presentation program, a training company's developer goes looking for a place at Anthropic to download the captured images from.

The images are already on the developer's side. The computer use tool on Claude Platform, which gives Claude screenshot, mouse and keyboard control of a desktop, is a client-side tool. The developer's application executes each call, so screenshots and files are captured and stored in the developer's own environment, not by Anthropic. To build the gallery, the application saves each image when it handles a `screenshot` call from the `computer_toolset_20260801` toolset.

The tool is also eligible for zero data retention (ZDR). That eligibility has an exception: restrictions apply to Covered Models, so it shouldn't be assumed to hold identically for every model that supports computer use.